How do an application and an autonomous agent communicate in Claude Managed Agents (beta)? They exchange messages. A message might carry a turn from the user, report what a tool returned, or give a status update. The term covers messages exchanged between the two sides, so it is not limited to the agent's output, and Managed Agents calls these messages events.